**Native token matching in tres-asset-balance-validation**

The tres-asset-balance-validation skill, from the TRES Finance plugin for Claude Code, matches native tokens such as ETH and BNB chain by chain first. It takes the `chain` field on DeBank's token entries and maps it to TRES platforms, so ETH on Ethereum is compared with `chain: "eth"` and ETH on Arbitrum with `chain: "arb"`. Balances across several chains are aggregated only as a fallback, when DeBank returns fewer entries than TRES Finance for the same symbol.